Origin Analytics, according to the listing for the Origin plugin in the Claude marketplace, connects Claude to an organization's live endpoint telemetry. The connection runs through what the listing calls a typed analytics graph, and that graph spans five kinds of things: endpoints, identities, sessions, prompts, and files.